# Handover note: taking over bucket monitoring

You now own monitoring for our customer-owned storage bucket on the Claude API. We receive `external_storage.failed` and `external_storage.recovered` through organization webhooks, which are in beta.

Our handler answers each delivery with `2xx` and only then calls `GET /v1/organizations/external_storage/{external_storage_id}`, using the event's `data.id`. The call carries the `anthropic-beta: efs-2026-10-01` header and our Admin API key. An `org:admin` token would also work. Treat the answer as a record of the past. `status.healthy` comes from the last of Anthropic's daily checks that reached a result, at the time in `status.last_checked_at`.

Two messages to the Anthropic account team are yours to send. The first goes out immediately when `status.healthy` is `false`, once for each failure, because Sealed Safety Data that doesn't reach the bucket might be lost. The second goes out when the field is `true` again, so they can confirm whether Anthropic needs to recover data from the time of the failure.

The events have gaps, so we never rely on them alone. Writes that break and heal between two daily checks might produce no event and leave `status.healthy` as it was. We watch for objects arriving in the bucket while we send requests, and we run a catch-up for missed events at a regular interval.

Two gaps need your own check:

- **Transcripts and Safety Cases.** The daily check can pass while only the IAM roles for these objects fail. Confirm that those objects keep landing in the bucket.
- **A stalled `status.last_checked_at`.** This means the check isn't reaching a result, and both events might be missed until it does. A removed or changed IAM role can be the cause, so inspect the roles that give Anthropic access.